# `AgentDefinition` in the Python Agent SDK

`AgentDefinition` is a dataclass in the Python Agent SDK that configures a subagent programmatically. Only two fields are required: `description`, a natural language statement of when to use the agent, and `prompt`, the agent's system prompt. Every other field defaults to `None`. Instances go into the `agents` dict of `ClaudeAgentOptions`, keyed by the agent's name.

```python
from claude_agent_sdk import AgentDefinition, ClaudeAgentOptions

options = ClaudeAgentOptions(
    agents={
        "code-reviewer": AgentDefinition(
            description="Reviews code changes",
            prompt="You are a code reviewer. Report issues in the diff.",
        ),
    },
)
```